**Q: Whenever Claude Desktop says it can't read my saved key, I have to dig the key out and paste it again, right? It happens a lot right after I log in to Linux.**

Often a restart is enough. If secure storage isn't available as Claude Desktop on third-party (3P) launches, restart the app once it is available, and you don't need to enter the API key again. Your case fits: on Linux the app can start at login before the keyring does.

On macOS, the app may be unable to access the keychain at launch, for example after the user dismisses the keychain prompt. Restart the app, and enter your password or click **Allow** if macOS asks. Enter the key again only if the **Claude can’t read your saved key** banner stays after that.